**In code review I told a colleague to pass `input_type=None` everywhere in our Voyage AI calls, so questions and passages get treated identically. It's a RAG pipeline for Claude. He pushed back. Who's right?**

Your colleague is. For every retrieval task with Voyage AI embeddings, RAG (retrieval-augmented generation) included, `input_type` should state what the text is: `"document"` for the passages you index and `"query"` for the questions you search with. Don't set it to `None`, and don't leave it out. Marking the text this way can create better dense vector representations for retrieval, which can lead to better retrieval quality. With the `voyageai` Python package:

```python
import voyageai

vo = voyageai.Client()
passages = vo.embed(["Refunds are issued to the original card."], model="voyage-4", input_type="document")
question = vo.embed(["Where does my refund go?"], model="voyage-4", input_type="query")
```